**Q: Checking my reading of `anthropic_beta_tunnel_certificate`: if `archived_at` comes back null, the certificate is still trusted, and a null `expires_at` means it never expires. Have I got that right?**

Both readings are correct. In the Anthropic Terraform provider's `anthropic_beta_tunnel_certificate` data source (public beta), `archived_at` records when the CA certificate was archived and is null if the certificate is still in the trusted set. `expires_at` gives the time at which the certificate expires, or `null` if it does not expire. The third timestamp, `created_at`, indicates when the certificate was registered. All three are read-only String attributes, and their times are written as RFC 3339 datetime strings.